**Q: Limits on custom headers for a telemetry destination in the Anthropic Terraform provider? Count, size, characters?**

A: The `headers_wo` argument of `anthropic_telemetry_destination`, which holds the request headers sent with every delivery, has these limits:

- It accepts at most 20 headers.
- Each name is at most 128 characters, and two names can't differ only in case.
- Each value is printable ASCII, at most 4,096 characters, and can't begin or end with a space.
- Names and values together are at most 16,384 bytes.

The combined limit applies on top of the individual ones, so a set of headers that each pass the name and value checks can still exceed 16,384 bytes in total.